# Code review: a draft Claude Code managed settings policy for plugins

The draft aims to give every machine the official plugin marketplace and the company's own:

```json
{
  "strictKnownMarketplaces": [
    { "source": "github", "repo": "anthropics/claude-plugins-official" }
  ],
  "extraKnownMarketplaces": {
    "your-marketplace": {
      "source": { "source": "github", "repo": "your-org/your-marketplace" }
    }
  }
}
```

**Comment 1.** `your-marketplace` won't register. An `extraKnownMarketplaces` entry must pass the `strictKnownMarketplaces` allowlist, and nothing here matches `your-org/your-marketplace`, so Claude Code refuses it.

**Comment 2.** The official marketplace has the opposite gap: it is allowed, but allowing registers nothing. It would depend on registering itself, which occurs only in an interactive terminal session where the allowlist permits it. A `-p` run never does so, nor does a terminal attached to a cloud session. Please add an explicit entry.

**Comment 3.** Without `{ "source": "skills-dir" }` on the allowlist, skills-directory plugins stop loading. Those are folders with a `.claude-plugin/plugin.json` under `~/.claude/skills/` or a project's `.claude/skills/`. The entry doesn't help if `strictPluginOnlyCustomization` locks any customization type.

**Suggested revision.** This version allows and registers both marketplaces, force-enables two plugins, and rejects `--plugin-dir`. The `your-org/*` wildcard needs Claude Code v2.1.223 or later.

```json
{
  "strictKnownMarketplaces": [
    { "source": "github", "repo": "anthropics/claude-plugins-official" },
    { "source": "github", "repo": "your-org/*" },
    { "source": "skills-dir" }
  ],
  "extraKnownMarketplaces": {
    "claude-plugins-official": {
      "source": { "source": "github", "repo": "anthropics/claude-plugins-official" }
    },
    "your-marketplace": {
      "source": { "source": "github", "repo": "your-org/your-marketplace" },
      "autoUpdate": true
    }
  },
  "enabledPlugins": {
    "code-formatter@your-marketplace": true,
    "deploy-helper@your-marketplace": true
  },
  "disableSideloadFlags": true
}
```